A historian has transcribed decades of a town's council minutes and wants a model to read a very large batch at once, then write a long summary. His programmer nephew needs two numbers before building the tool: how much text fits into one request, and how long the reply can be.

For Claude Opus 5, the context window is 1M tokens. The context window is the amount of text, measured in tokens, that the model can work with at one time. That 1M figure is both the default and the maximum, so the standard size is already the largest one available for Opus 5.

The reply has its own limit. Claude Opus 5 supports up to 128K output tokens. If the minutes exceed the 1M window, the nephew will have to split them across requests.